A `.git` file counts as stray when its `gitdir:` line names a path that doesn't lead to a valid git repository. On Claude Code versions earlier than v2.1.302, combined with git 2.56 or newer, such a file in the directory listed after `the protected checkout` caused Claude Code to refuse a worktree, the isolated checkout for a session. Updating Claude Code and trying again resolves it, and removing the `.git` file also works provided the `gitdir:` path is gone. The refusal in that situation ended with `could not be resolved`.